For small jobs, a landscaping-quote tool wants plain agent sessions with one tool option switched off. Its developer blanks the value in a request template, and every small job now fails at the start with a 400.

The template sends `"async_tools": null` to Claude Managed Agents (beta, header `managed-agents-2026-04-01`), and the API doesn't accept `null` for that field. A session without async tools can be created in two valid ways. One is to leave `async_tools` out of the create request entirely. The other is to disable it explicitly:

```json
"async_tools": {"type": "disabled"}
```

Either way, the response has `{"type": "disabled"}`. The explicit form suits a fixed template, because the key can stay in place while its value changes. Code that reads the response should look for that object, even when the request omitted the field.